Before a class where the professor may call on them, a law student can rehearse predicted questions with `/law-student:cold-call-prep`, the Cold Call Prep agent. Turning class notes and a casebook into a new outline, or extending an existing one, is handled by `/law-student:outline-builder`, the Outline Builder. A case brief in whatever format the student prefers comes from `/law-student:case-brief`, the Case Briefer. Anthropic's Claude for Legal repository groups these agents in its `law-student` plugin.